# The anthropic_telemetry_destination Resource

In the Anthropic Terraform provider, `anthropic_telemetry_destination` describes an OpenTelemetry destination. Such a destination has four parts: an OTLP/HTTP endpoint, the request headers sent with each delivery to that endpoint, the contents of the exported spans, and the set of workspaces that it covers. Destinations belong to an organization. When several enabled destinations cover the same workspace, that workspace's spans go to each of them.

Two arguments are required, `endpoint_url` and `workspaces`. The provider's documentation gives this example, in which the URL is a placeholder:

```terraform
resource "anthropic_telemetry_destination" "example_telemetry_destination" {
  endpoint_url = "https://gateway.example.com"
  workspaces   = { all = {} }
}
```

Four more arguments are optional: `display_name`, a human-readable name of 1 to 255 characters, then `headers_wo`, `headers_wo_version` and `traces`. The `traces` argument holds the settings for the traces that the destination receives. The example omits it, so every trace setting takes its default.

The value `all` in the example covers every workspace that exists now and every one created later. The `exclude` option has the same reach but skips the workspaces that it lists. On Claude Platform on AWS, both options apply to every Region. One configuration can list no more than 100 workspaces, so wider coverage needs `all`, or `exclude` with the workspaces to leave out.

Terraform also tracks changes to the list. If someone adds or removes a workspace outside Terraform, the plan shows the difference and the apply reverses it, which can start or stop the export for that workspace. Teams that manage the list outside Terraform should set `lifecycle { ignore_changes = [workspaces] }`.